**The idle timeout error message in Claude Code**

The idle timeout error is the message Claude gets when an MCP tool goes too long without sending a result or a progress update and Claude Code ends the call. It looks like this:

```plaintext
MCP server "rooms" tool "install_on_tablets" sent no response or progress for 300s; aborting.
```

The text names the MCP server (`rooms`), the tool (`install_on_tablets`) and the length of the silence. Here `300s` means 300 seconds, or five minutes, the default for a server connected at a URL over HTTP.